The `Results` column in an ad platform export can mean different things from one campaign to the next, warns the ad-manager skill in Anthropic's Small Business plugin. One row's result may be a lead form while another's is a page view. Claude is told to check the `Result type` column if the file has one. If it does not, Claude should say the results are not comparable across campaigns rather than summing them.